The Invezgo connector for Claude, which supplies Indonesia Stock Exchange (IDX) data and reads the user's Invezgo portfolio, has two access requirements. Users sign in with OAuth. They also need an Invezgo account with an active plan, and the qualifying plans are ADVANCE, PRIME, MAX or ELITE. Both conditions are stated in the connector's Claude marketplace listing.